**Q: Fast sanity check for a Zoom Probe SDK setup?**

The Probe SDK 5-Minute Preflight Runbook in the partner-built Zoom plugin, part of Anthropic's knowledge-work-plugins repository, lists four "quick probes," short checks to run before deep debugging:

- The permissions prompt appears and resolves as expected.
- The devices list contains the microphone, speaker and camera you expect.
- The video diagnostic renders to the selected target.
- The network diagnostic emits stats and a final report.

Together they cover permissions, devices, video and network. The runbook follows them with a fast decision tree that matches symptoms, such as failing video diagnostics or an incomplete network diagnostic, to the causes they point to.